**Q: My MCP server adds new tools while it's running. Does the client have to keep asking whether anything changed, or can the server just tell it?**

The server can tell it. The Model Context Protocol (MCP) supports real-time notifications between servers and clients. When a server's available tools change, for instance because new functionality became available or an existing tool was modified, the server can send a tool update notification to connected clients.

These are JSON-RPC 2.0 notification messages, which means that they expect no response. The client receives the message and doesn't send anything back for it.

In protocol version `2026-07-28`, change notifications are opt-in. A client gets them only after it opens a long-lived `subscriptions/listen` stream that names the notification types it wants.